When a device takes its configuration from the Enterprise Admin Console, or from MDM (directly or by way of a bootstrap server), an administrator can move a user's data to another machine at the folder level. The application-data directory and its related folders are placed at identical paths on the new device. In Claude Desktop on third-party (3P) this method is called a copy, as opposed to an export and import, in which the user moves a zip file.